**No proxy here, so is the header change a non-event?**

*We call the Claude API directly, with nothing in between. Can I skip the API key header item when I upgrade the Anthropic SDK to API version `2026-10-21`?*

Search your own codebase before you skip it. After the upgrade, the SDK carries the API key in `Authorization: Bearer <key>` and no longer in `X-Api-Key`. The Claude API accepts both headers, so the risk is in code of yours that reads the old one. Three typical places are middleware that inspects outgoing requests, a log filter that matches on the header name, and a test stub that expects `X-Api-Key`. Update each one to look at `Authorization`, and note that the value now starts with `Bearer `:

```text
# Before
X-Api-Key: <key>

# After
Authorization: Bearer <key>
```